**`npm run build` and `npm run serve` for testing an MCP App**

`npm run build` and `npm run serve` are the two scripts for testing an MCP App, an interactive UI for a Model Context Protocol server, in a TypeScript project set up as in the "Build an MCP App" guide. The first builds the UI with `vite build`, and the second starts the local server with `npx tsx server.ts`. With the default configuration the server is available at `http://localhost:3001/mcp`.

macOS/Linux:

```bash
npm run build && npm run serve
```

Windows PowerShell:

```powershell
npm run build; npm run serve
```